**Q: A coworker told me that saved logins for Claude's browser tasks went out to everybody worldwide on launch day. I haven't seen the option. Was she right?**

She was mistaken. As announced in Anthropic's Claude changelog on Dec 18, 2026, saved logins were in beta and rolling out gradually on Pro, Max, and Ultra plans in the US. The entry listed the account type as individual. Because the rollout was gradual, being on one of those three plans in the US didn't guarantee access on the first day. Saved logins let you store a site login once so that Claude's cloud browser can sign in for you later, and the option to select is "Save for next time" when you sign in during a browser task.